Write down an Amazon Bedrock account's retention mode before you replace it with `none` for zero data retention (ZDR), because a later test might send you back to it. After the change, you send a test request to each model that the `bedrock-mantle` check of `allowed_modes` missed. Most outcomes are simple: an answer means the model works with ZDR. The case that calls for restoring your recorded mode and contacting the Anthropic account team is a `ValidationException` about the retention mode.